Hooks that enforce standards automatically are one of five features that define a particular way of building a Claude Code plugin. Alongside that automation come a manifest filled out with all recommended metadata fields, several component types (commands, agents, skills and hooks), skills enriched with references and examples for detailed information, and components integrated so that they work together cohesively. These five are listed as the key points of the standard plugin example, the `code-quality` plugin in the plugin-structure skill in Anthropic's anthropics/claude-plugins-official repository.